On the analysts' Macs, Code sessions open without trouble. On the shared Linux compute server they reach over SSH, a session won't start. Farah, the systems administrator, has already confirmed that the server's start-up wrapper exists, is executable and is named correctly.

For Code sessions in Claude Desktop on 3P, that wrapper is a corporate launcher, the organization's program for starting Claude Code. On an SSH host there is a further cause to examine, namely the checks on the host. They cover two topics: the version check on the SSH host, which the launcher has to pass, and a launcher that runs its own copy of Claude Code. Farah should verify that her launcher passes the version check and see whether it runs a separate copy in place of the engine at the path Claude Desktop passes. A Windows host over SSH starts sessions without a launcher.